**Device-code and browser flows: refresh token storage**

The device-code and browser flows are two ways to run in-app Entra ID sign-in in Claude Desktop on 3P with Microsoft Foundry. With either, the app stores the refresh token encrypted with the operating system's secure storage: Keychain on macOS and DPAPI on Windows. The two flows keep the same token against the same app registration. Switching from one to the other later does not by itself prompt users to sign in again.